**How to manage a message batch with the Anthropic Python SDK**

All message batch methods in the Anthropic Python SDK are reached through `client.messages.batches`, a resource nested under Messages. In the code here, `client` is an SDK client instance, `params` is a dictionary of request arguments, and `message_batch_id` identifies one batch.

1. Create the batch. The `create(**params)` method posts to /v1/messages/batches and returns a `MessageBatch`.

```python
batch = client.messages.batches.create(**params)
```

2. Look the batch up again. Passing the ID to `retrieve` issues GET /v1/messages/batches/{message_batch_id}, and the return type is again `MessageBatch`. To see batches as a collection, use `list(**params)`, which calls GET /v1/messages/batches and returns `SyncPage[MessageBatch]`.

```python
batch = client.messages.batches.retrieve(message_batch_id)
```

3. Fetch the results. They have a separate method and path: `results` calls GET /v1/messages/batches/{message_batch_id}/results and returns a `JSONLDecoder[MessageBatchIndividualResponse]`.

```python
results = client.messages.batches.results(message_batch_id)
```

4. Cancel or delete the batch if needed. These are two distinct operations. Cancelling uses POST /v1/messages/batches/{message_batch_id}/cancel and returns a `MessageBatch`. Deleting uses DELETE /v1/messages/batches/{message_batch_id} and returns a `DeletedMessageBatch`.

```python
cancelled = client.messages.batches.cancel(message_batch_id)  # MessageBatch
deleted = client.messages.batches.delete(message_batch_id)    # DeletedMessageBatch
```

Of the six methods, `create`, `retrieve` and `cancel` share the `MessageBatch` return type, while `list`, `results` and `delete` each return something different.